**Where the full OEE breakdown lives in the daily report**

Anyone who needs all three OEE (overall equipment effectiveness) components for every asset finds them in the OEE table, which sits under the plant map in the Claude for Manufacturing daily report. The map above that table serves a different job and carries caveats of its own. Its machine positions are approximate rather than scaled, and it shows conditions as of the last export, a fact it states, rather than live data. That map is the floor view of the `daily-production-report` skill.